**How `/pdf-viewer:fill-form` has Claude obtain values**

The AI-assisted approach of `/pdf-viewer:fill-form`, a command in Anthropic's PDF Viewer plugin, gives Claude two options for each field of a PDF form. Claude can infer the value from conversation context, with a name, date or email as the listed examples. Otherwise it asks the user, and it is told to describe the field by its visual label, meaning the text printed on the page, as in "the 'Date of Birth' box on page 1".